Blocking tool use still works on the Claude models that refuse to be forced into it. Claude Fable 5.1 and 5.2, Claude Mythos 5.1 and 5.2, Claude Opus 5.5 and 5.6, and Claude Sonnet 5.5 and 5.6 reject requests that require a tool (types `any` and `tool`), yet a Claude API request to any of them may leave the decision to Claude or forbid tools altogether. The two `tool_choice` values that remain usable are `auto` for the former and `none` for the latter.

```json
{"type": "auto"}
{"type": "none"}
```